**Q: I'm fairly sure the browser tools in Claude's beta Messages API include a middle-button click, and that it can target a page element rather than just x/y pixels. Have I got that right?**

Yes, on both points. The `browser` toolset has a tool named `middle_click`, which middle-clicks either at a viewport coordinate or on an element identified by reference. Its input type is `BetaBrowserMiddleClickInput`, and the call is a `BetaBrowserMiddleClickToolUseBlock`. In this API, a viewport coordinate is a point measured in pixels from the left and top edges of the browser viewport. An element reference, such as `"ref_7"`, comes from an earlier `read_page` or `find` result. References are scoped to the tab that produced them and become stale after navigation or a major re-render.